Canned tool results are prepared responses that a stubbed tool can replay during an eval of a Claude app. Replaying them is optional. Stubs come into use when the real tools can't be run safely or reproducibly, and they change what is graded: the eval looks at the model's tool calls and its response text instead of the downstream effect the real tool would have had.